**Fetching a whole remote session transcript across pages**

A single response from the Compliance API's Retrieve remote session messages endpoint holds at most 1000 messages, and only 100 unless you ask for more through `limit` (which cannot go below 1). For a longer transcript, copy the response's `next_page` value into the `page` query parameter of the following request, treating it as an opaque string, and stop only when `next_page` comes back null. The earliest messages arrive first; to begin from the other end, send `order=desc` instead of the default `order=asc`.

```http
GET /v1/compliance/apps/sessions/remote/{claude_remote_session_id}/messages?page={next_page}
```